**What happens if my credential provider raises a plain Python exception in the middle of a request in the Anthropic Python SDK?**

The send loop wraps it as `APIConnectionError`, the class that covers transport failures, and that error gets retried. This applies to any exception that doesn't derive from `AnthropicError`, the root of the SDK's error hierarchy.

For that reason the CLAUDE.md contributor guide in anthropics/anthropic-sdk-python says that in-flight errors derive from `AnthropicError`. The rule covers anything raised while a request is in flight, and the guide names four places it can come from: credential providers, auth flows, middleware and transports.